Claude Platform's Compliance API includes a set of session endpoints, open only to Claude Enterprise organizations. They do two jobs for compliance reviewers: listing the sessions that users run in Claude apps and agents, such as Cowork and Claude Code, and retrieving the transcript of each one. A session here means a single conversation with Claude. The supported uses are eDiscovery (electronic discovery) exports and data loss prevention (DLP) enforcement. Coverage of some products is still in beta.